**Zoom RTMS screen share parameters**

Screen share parameters in Zoom RTMS have four fields, according to the manual WebSocket example of the partner-built Zoom plugin (anthropics/knowledge-work-plugins). `content_type` is 3 for RAW_VIDEO, `codec` is JPG, PNG or H.264, and `resolution` is SD, HD, FHD or QHD. `fps` has a range of 1 to 30, but a share encoded as JPG or PNG can go no higher than 1 frame per second. The sample asks for FHD JPG at that limit:

```javascript
{
  content_type: 3,     // 3=RAW_VIDEO
  codec: 5,            // 5=JPG, 6=PNG, 7=H.264
  resolution: 3,       // 1=SD, 2=HD, 3=FHD, 4=QHD
  fps: 1               // 1-30 (JPG/PNG max 1)
}
```